A full recomputation of the request can follow a mid-session settings change in Claude Code even when the model and the conversation stay the same. Adjusting the effort level has this result on most models, because they maintain one prompt cache per effort level and the new level cannot use what the old one cached. Certain models are exceptions and hold on to the cache across an effort change.